Categorizing transactions, reconciling the books, posting journal entries and running custom reports are the tasks that one Claude marketplace listing says become available through its connection. The listing adds that these tasks reach "across all your businesses or clients." The plugin making this claim is Kick, which connects Claude to the accounting ledger of the same name.